`The block is bound to a different conversation` appears in the logs of a grant-writing assistant that runs on Claude Fable 5.2. An admin had swapped the model that gives it guidance while drafts were still in progress.

That guidance comes from the advisor tool (beta), and changing the advisor's `model` is an edit to `tools`. The prefix check tests whether anything before a thinking block has changed, `tools` included. On Claude Fable 5.2 and Claude Mythos 5.2, sending earlier thinking blocks back after the swap fails the check with a 400 error.

Apply the swap to new conversations. For drafts already affected, send the `thinking-binding-controls-2026-08-01` beta header and have the API drop the blocks:

```json
"thinking": {
  "type": "adaptive",
  "block_binding": {"prefix_mismatch_behavior": "drop_block"}
}
```

Treat `"drop_block"` as a stopgap, because dropping blocks can raise output tokens.